**Migrating chat data with Zoom's API**

Each kind of chat data has its own POST endpoint for migration in Zoom Team Chat. Messages go to `/chat/migration/messages` (`MigrateChatMessages`) and their reactions to `/chat/migration/emoji_reactions` (`MigrateChatMessageReactions`). A chat channel is migrated at `/chat/migration/users/{identifier}/channels` (`MigrateAChatChannel`) and channel members at `/chat/migration/channels/{channelId}/members` (`MigrateChannelMembers`). 1:1 conversation or channel operations use `/chat/migration/users/{identifier}/events` (`Migrate1:1ConversationOrChannelOperations`). The Zoom plugin's `team-chat.md` reference in anthropics/knowledge-work-plugins groups these under the Zoom Team Chat API's Chat Migration tag.